Someone who needs the fields, tables or line items held inside a document may have that document as a PDF, an image, an Office file or a spreadsheet. All four formats are named as inputs in the Claude marketplace entry of a plugin that says it pulls such content out from chat. The plugin making that claim is called Extend.